**How long Claude Code lets a hook run**

Default hook time limits in Claude Code range from 1.5 to 600 seconds, set either by the hook's type or by its event.

| Default | Applies to |
| :- | :- |
| 600 seconds | Command, HTTP and MCP tool hooks |
| 60 seconds | Agent hooks |
| 30 seconds | Prompt hooks, and the `UserPromptSubmit`, `Interrupt`, `PreModelSwitch` and `PostModelSwitch` events |
| 10 seconds | The `MessageDisplay` event |
| 1.5 seconds, shared | Hooks on the `SessionEnd` event |

To give a hook a different running time, set its `timeout` field.